Ravi is moving his company's Claude Code policy from one distribution channel to another. Before copying everything across, he wants to know which entries might depend on where they come from.

Most Claude Code managed settings keys work through any of the four delivery mechanisms: server-managed settings, MDM or OS-level policy, a `managed-settings.json` file, or the Windows `HKCU` registry. Three groups of keys are tied to particular sources:

* **Delivery controls**: `policyHelper`, `wslInheritsWindowsSettings`, and `managedSourcesBehavior`
* **Gateway login keys**: `forceLoginGatewayUrl`, `gatewayInternalNetworks`, `inferenceIdpOidc`, and the `"gateway"` value of `forceLoginMethod`
* **Sign-in keys**: `enforceAnthropicSignIn` and `allowedAdminConsoleOrgUUIDs`

For `forceLoginMethod`, the listed item is the `"gateway"` value specifically. Ravi searches his policy for these names, and for each match he reads the Scope line of that entry in the settings reference to see which sources can set it.